**Q: My `ant beta:worker` process handles tool calls one after another, even when several session threads are active. Can it run them in parallel?**

It can, with a flag. Anthropic CLI 2.16.0, released on 2026-12-03, added `--max-concurrent-calls` to the beta commands `ant beta:worker poll` and `ant beta:worker run`. With a value above 1, or a negative value for no limit, the tool calls of different session threads run in parallel.

```sh
ant beta:worker poll --max-concurrent-calls 4
```

What you are seeing is the default, which that release left unchanged: calls still run one at a time unless you pass the flag. The parallelism applies to calls that come from different session threads.